How much data can an agent move through Git? An architecture firm asks because its agent commits large 3D building models, and one planned push is about 3 GiB.

A self-hosted Claude Managed Agents server applies two separate limits, both in bytes:

- `git.max_push_bytes` (`CMA_GIT__MAX_PUSH_BYTES`) is the most that one push can send. The default is `2147483648`, or 2 GiB.
- `git.max_session_transfer_bytes` (`CMA_GIT__MAX_SESSION_TRANSFER_BYTES`) is the most Git traffic that one server carries for one session, uploads and downloads together. The default is `8589934592`, or 8 GiB.

The 3 GiB push exceeds the first default, so the firm must raise `git.max_push_bytes` or split the work into smaller pushes. Splitting doesn't reduce the session total, which also includes downloads.

Each setting has a minimum of `1048576`. The session limit additionally accepts `0`, which means no limit. Git LFS isn't a way around either number, because the server doesn't support it.